Save a responder's present monthly cap before you change it for an incident, because that saved value is what you put back when the incident ends. In a Claude Enterprise organization, the lookup filters by user ID and by the monthly period. Its rows show whom the limit covers (`scope`), the cap (`amount`, where `null` means unlimited) and the spend so far (`period_to_date_spend`). The Spend Limits API exposes this in Python as `effective.list` under the SDK's beta namespace, using an Enterprise Admin API key scoped `read:spend_limits`:

```python
client = anthropic.Anthropic()

rows = client.beta.organization.spend_limits.effective.list(
    user_ids=["user_01AbCdEfGh"], period=["monthly"]
)

recorded_caps = {
    row.scope.user_id: row.amount for row in rows if row.scope.type == "user"
}
```